**Q: I keep seeing "plugins" mentioned in Cowork. What are they, and where do people get them?**

A plugin is a package that extends what Claude can do in Cowork. One installation can add several things in a single step: skills, MCP connectors, subagents, commands, or hooks. You don't have to set up each piece as its own install.

There are three places a Cowork plugin can come from. You can pick one from the plugin marketplace, your organization can provide it, or you can upload a plugin file yourself. One caveat applies to plugins that bundle connectors: installing doesn't add or sign you in to them, so you add or connect each one afterward from the plugin's **Connectors** tab.